The developer of a recipe-scaling assistant wants to cut what it spends on the Claude API, but the app stores only the answer text. Nothing records how many tokens each call consumed, so she wonders whether the cost review has to wait.

It can start now. Adding a log of `response.usage`, the token counts returned with each Claude API response, for every request is itself a free win, meaning a change that carries no loss of output quality. She lists it among the changes to make. Meanwhile she estimates spend by reading the request-building code: the size of the system prompt and tool schemas, any reference material inlined into every request, the depth of tool loops, and the `max_tokens` setting. Once the logging has captured a representative day, cache hit rate, the input/output split and thinking spend become measurements at zero API cost.